**`Anthropic::Client.new` and a first raw-schema request in Ruby**

`Anthropic::Client.new` creates the Claude Ruby SDK client, and one call to `client.messages.create` then sends a structured outputs request, meaning a request whose reply must follow a JSON schema. The call takes `model`, `max_tokens`, `messages` and `output_config`, and the schema goes under `format` beside `type: "json_schema"`.

```ruby
client = Anthropic::Client.new

response = client.messages.create(
  model: Anthropic::Model::CLAUDE_OPUS_5_6,
  max_tokens: 1024,
  messages: [{ role: "user", content: "Name the capital of France." }],
  output_config: {
    format: {
      type: "json_schema",
      schema: {
        type: "object",
        properties: { city: { type: "string" } },
        required: ["city"],
        additionalProperties: false
      }
    }
  }
)
```